**History looks right, tool result looks right, continuation still rejected. Python SDK, Claude calling my tools from code. What did I drop?**

Check for the `container` parameter first. In programmatic tool calling on the Claude API (it requires the code execution tool, version `code_execution_20260120` or later), Claude's script waits inside a container for your result. The paused response identifies that container:

```json
"container": {
  "id": "container_xyz789",
  "expires_at": "2026-01-20T14:30:00Z"
}
```

Pass that `id` back when you continue, as `container="container_xyz789"` in `client.messages.create`. A continuation that has pending programmatic tool calls and no container ID is rejected by the API. Don't read `expires_at` as your deadline: the pending call times out after about 4 minutes, before that timestamp, and raises a `TimeoutError` inside Claude's code.